What should a router do with reasoning that the next model might not be able to read? On the Claude API with preserved thinking, it should leave that reasoning in place. As of 2026-09-03, a model switch did not fail a request in either `"error"` or `"drop_block"` mode, and unreadable blocks were dropped by the API. Client-side removal, by contrast, is a history edit in its own right. The rule is never to strip thinking on a switch, since doing so can surface as a break like `predecessor_missing`.